# Decision guide: does Anthropic's zero data retention agreement reach this product?

A zero data retention (ZDR) agreement with Anthropic covers a closed list of products. The questions below sort out whether a given kind of use is on that list.

**Is there an approved arrangement at all?** ZDR is available to some Claude Platform (Claude API) customers and some Claude Code for Enterprise customers, subject to Anthropic's approval. Without an approved arrangement, the remaining questions do not arise.

**Is the account on a consumer plan?** ZDR agreements concern certain commercial products, including the Anthropic Messages API and Claude Code on Enterprise plans. Claude Free, Pro and Max are consumer products and fall outside them. So does Claude Code when it is used from an account on one of those plans.

**Does the use fit one of three categories?** Under a ZDR agreement, these are the only products to which zero data retention applies:

- eligible Anthropic APIs
- Anthropic products that use your Commercial organization API key
- Claude Code for Enterprise plans

The word "eligible" matters in the first category, because an API is covered only if it is an eligible one.

**If the product is Claude Code, how is it accessed?** The same tool lands on either side depending on the route:

| Route into Claude Code | ZDR applies under the agreement? |
|---|---|
| Via the API, with your Commercial organization API key | Yes |
| On an Enterprise plan | Yes |
| From a Free, Pro or Max account | No |

Anything that fits none of the three categories should be treated as outside the agreement.